The text `Structured output provided successfully` turns up in a Claude Agent SDK message stream as the content of a `tool_result` block when structured outputs are in use and the agent's object matches the schema. That block is half of a pair. Its partner is a `tool_use` block whose input holds the object the agent built for the developer's JSON Schema. Together they form one call to `StructuredOutput`, the tool Claude Code adds when TypeScript's `outputFormat` or Python's `output_format` is set.